**New to Managed Agents and building a little progress view for workflow runs. How much room should I leave for the names and descriptions?**

Plan for 64 characters for `name` and 256 characters for `description`. The Claude Managed Agents server shortens those fields to these lengths, and the same two numbers apply to runs and to phases.

With dynamic workflows (in beta), an agent writes a program that runs many agents, a run is one execution of it, and phases are the stages of that run, such as "Read the contracts" followed by "Reconcile the findings". If a label in your view looks cut off, the server's shortening may be the reason.